**Where MCP access tokens come from**

The access tokens that a Model Context Protocol (MCP) client uses at a protected MCP server are issued by a role that also handles any interaction needed with the user. That role can live alongside the MCP server, which acts as the OAuth 2.1 resource server, or be an entirely separate entity. How it is built internally is beyond what the 2026-07-28 MCP specification covers. The role is called the authorization server.